# Worked Example: Preparing a Discovery Agent for a Web Service

Suppose an engineer wants Claude Opus to search a web service for vulnerabilities, has a sandbox that runs it, and has drafted a long checklist of things to inspect. Here is the setup reworked according to Anthropic's guide "Using LLMs to secure source code" (May 27, 2026).

**Drop the checklist.** Anthropic found that more prescriptive prompts make discovery worse for frontier models, since long checklists tend to cut creativity and yield fewer novel bugs. The engineer instead makes the threat model, architecture docs and earlier scan results available for loading on demand.

**Rewrite the prompt in three parts.**
- *Goal and context:* why the scan is happening, what system is scanned and what a finding that matters looks like. How to scan is left to the model.
- *Vulnerability class, if wanted:* one suggested by prior CVEs or the codebase's language, with what it does and where it tends to live.
- *Output:* a structured report with fields such as rationale, finding, impact and severity, ordered so the reasoning builds, and an escape hatch for exiting early on weak findings.

**Supply tools.** The agent gets `grep` and `glob` for searching code, and the team's security tools, such as static analysis (SAST) scanners or fuzzers. The engineer asks the model which tools the task needs, provides them, and lets it build its own. One pentesting team added tools for sending requests, checking responses and querying traffic logs, which improved its true-positive rate to nearly 100 percent.

**Ask for proof.** Because a sandbox exists, the agent builds a proof of concept (a script, crashing input or failing test), which helps it pin down the finding and gives the verification agent concrete evidence. Anything it cannot reproduce is still reported, flagged as unproven, so recall stays high.